An enablement lead at an insurance broker spent a quarter encouraging staff to use connectors and skills with Claude. After the teams moved to unified Claude, the experience that joins chat and Claude Cowork, he checks the rankings in Claude Enterprise analytics and the numbers seem lower than what he hears from the teams.

Before concluding that adoption fell, he should account for a known gap. Most chat and Cowork usage from members who have unified Claude is reported on a separate line called "Chat and Cowork unified". The Top connectors and Top skills cards don't include that line yet. As a result, the two cards leave out usage reported there, and a drop on those cards after the move doesn't by itself show that members use connectors or skills less. He notes the gap whenever he presents before-and-after figures from those cards.